# How to set up the Sentry triage quickstart

These steps take the Sentry triage quickstart in `anthropics/claude-quickstarts` from nothing to a first report. The result is a scheduled Claude Managed Agent that ranks Sentry issues.

1. **Check the tools.** You need `uv`, the `ant` CLI 2.0+, `jq` and Claude Code. Sign in once with `ant auth login`, a login that the CLI and the SDK share, or put only `ANTHROPIC_API_KEY` in `.env`.
2. **Pick the target.** Claude lists the organizations and projects that you can access through the Sentry plugin's MCP tools. If the plugin's `sentry` server is not authenticated, run `/mcp` and sign in. The choice is yours: `skill.md` tells Claude not to infer a production project.
3. **Create the resources.**

```bash
uv sync
./agents/setup.sh --org <organization-slug> --project <project-slug>
```

The script writes `sentry-config.json`. Then `ant apply` creates the agent, environment and vault (the store for the Sentry credential) and writes `claude-lock.json`, and `oauth_setup.py` opens a browser consent. Read the `credential: validation status` line. `invalid` points to the SSO/custom-scheme limitation, in which the organization rejects the user-bound OAuth token.

4. **Deploy and test.**

```bash
uv run python deploy.py
uv run python run_now.py
```

`deploy.py` takes the three IDs from `claude-lock.json`, creates the deployment and appends `CLAUDE_DEPLOYMENT_ID` to `.env`. `run_now.py` streams a manual run and downloads `TRIAGE_REPORT.md` to `reports/<session_id>/`. Watch the stream for `session.error`.

5. **Decide about the schedule.** Claude is told to ask before leaving the cron deployment active.

For a later change of prompt or model, edit `agents/sentry-triage.md` and run `./agents/setup.sh` again. That publishes the change and re-pins the deployment to the new agent version.